To post summaries to channels and pick up team context, Anthropic's sales plugin (anthropics/knowledge-work-plugins) relies on a chat connector such as Slack or Microsoft Teams. Reaching customer threads, drafts, meetings and booking takes an email and calendar connector, for example Gmail, Google Calendar, Calendly or Microsoft 365. Working with opportunities, accounts, contacts and record updates calls for a CRM connector, and the plugin's README names HubSpot, Close and Salesforce as examples.